**Q: My team lives in Slack and I've heard Claude works with it somehow. Is that one integration or several?**

A: There are two, and Anthropic introduced both on October 1, 2025. The first, Claude in Slack, adds Claude directly to your Slack workspace, so you can get its help inside channels and threads. The second runs in the other direction: the Slack connector links Slack to the Claude apps, so that Claude can search your Slack messages and reference the relevant ones while you talk with it there. Anthropic describes the first as a way to get help right in Slack conversations and the second as a way to pull in Slack context, for example during a deeper research project.